The `backup_dir` argument of the Python helper `backup_file` is the folder that receives a copy of a file before Claude edits it with the Claude API's text editor tool (`str_replace_based_edit_tool`). Keep that folder outside the directories Claude can edit. The helper prefixes the base name with `uuid.uuid4()`, copies with `shutil.copy`, and returns `None` when the file doesn't exist.

```python
def backup_file(file_path, backup_dir):
    """Create a backup of a file before editing."""
    # Keep backup_dir outside the directories that Claude can edit
    backup_name = f"{uuid.uuid4()}-{os.path.basename(file_path)}"
    if os.path.exists(file_path):
        return shutil.copy(file_path, os.path.join(backup_dir, backup_name))
    return None
```